Nothing happens when a community radio station's scheduling agent tries to swap two shows. The session just sits idle, although the developer runs an up-to-date environment worker and assumed it dealt with approvals.

In Claude Managed Agents (beta), tool runners and environment workers (Python SDK 2.16.0, TypeScript SDK 1.16.0, Go SDK 2.17.0 and later) act on a custom tool call's outcome, but they never approve or deny for the application. When `evaluated_permission` is `ask`, the application sends a `user.tool_confirmation` event carrying the call's event ID. In Python:

```python
client.beta.sessions.events.send(
    "sesn_011CZkZAtmR3yMPDzynEDxu7",
    events=[
        {
            "type": "user.tool_confirmation",
            "tool_use_id": "sevt_011CZkZbMpR8aS3Wtv5Yq2Ln",
            "result": "allow",
        },
    ],
)
```

To refuse the swap, set `result` to `"deny"` and explain why in `deny_message`. Confirming a call that is not `ask` returns a 400 error.